**Simple default or precise placement for Claude prompt caching**

A team adding caching to its Claude API calls has one decision to make first: let the API pick the block to cache, or pick the blocks itself. Letting the API pick is what Anthropic recommends. It is called automatic caching and needs only one `cache_control` parameter at the top level of the request. Picking blocks by hand suits cases that call for fine-grained control; this is manual cache control, where `cache_control` is attached to specific content blocks. Both approaches use the value `{"type": "ephemeral"}`.